A six-figure cost, a months-long rollout, and significant overlap between vendors were what OpusClip's revenue team faced in the go-to-market stack planned by September 2025, Anthropic's case study reports. The plan, drawn up by Head of Enterprise Revenue and Partnerships Franz-Josef Schrepf, combined revenue intelligence, sales engagement, data enrichment, signal providers, and CRM middleware. That October, Schrepf began trying a tool already in use among the company's engineers but not yet on the go-to-market side: Claude Code.